# Worked example: automating a Claude Enterprise organization with the Admin API and related APIs

An administrator of a Claude Enterprise (claude.ai) organization has three jobs to script. Each relies on a beta capability from December 2026.

**Job 1: report cost by team.** Project tags classify the organization's usage and cost. A tag has a key with a list of values. Since December 10, 2026, the Admin API for project tags (beta) lets the administrator's own systems list the tag keys, add values to a key's list, and set the tags on claude.ai projects. When a new team forms, the script adds a value for it to the relevant key and tags the team's projects. The report comes from the Usage and Cost Analytics API, which breaks down usage and cost by claude.ai project and by project tag. That breakdown is in beta for Claude Enterprise organizations with access to project tags.

**Job 2: update the IP allowlist after an office move.** The Admin API offers two operations on the allowlist, read and replace, in beta since December 9, 2026. The script reads the current list, builds the intended list, and replaces it. Claude Console organizations have the same capability.

**Job 3: see the labels on uploaded files.** This job uses the Compliance API. Its Activity Feed shows the Microsoft Purview sensitivity labels (MIP labels) of files that members upload to a chat or a project. The file metadata and chat messages endpoints can also return labels for files in chats. Labels are in beta for Claude Enterprise organizations.